Two co-founders have just launched a scheduling app for yoga studios. They want to put it in front of people who hunt for software deals, run a discount, show trustworthy numbers about the business, and keep up with what buyers write about it.

Dealpuffin, a plugin in the Claude marketplace described as a SaaS coupon marketplace for early adopters, covers the seller's side as well as the buyer's. Its listing says it helps founders do five things: list products, sync billing coupons, publish deals, attach verified proof points, and manage reviews. The listing's examples of proof points are MRR (monthly recurring revenue) and uptime.

All five jobs, the listing says, run through the Dealpuffin skill and remote MCP (Model Context Protocol). Tool names that match this work include `submit_product`, `connect_coupon_provider`, `publish_coupon` and `connect_proof_point`.